**Preflight: three questions before a Python job calls `messages.create()` for JSON**

Consider a nightly job, written with the Claude Python SDK, that sends product reviews to Claude and stores a rating for each one as JSON. Three questions settle how the request is built.

**1. Which parameter asks for JSON?** JSON outputs, one of the two structured outputs features of the Claude API, control the format of the response. A direct `messages.create()` call sets `output_config: {format: {...}}`, and `output_config.format` is the canonical API-level name.

**2. Does the model support it in this organization?** Support covers Claude Haiku 4.5 and 5.5; Claude Sonnet 4.6, 5, 5.5 and 5.6; and Claude Opus 4.5, 4.6, 4.7, 4.8, 5, 5.5 and 5.6. Claude Fable 5, 5.1 and 5.2 and Claude Mythos 5, 5.1 and 5.2 are supported too, with one exception. In a CMEK organization, JSON outputs and strict tool use (`strict: true` on a tool) are both unavailable for Fable and Mythos models. A job running there on one of them omits `output_config.format` and `strict` and validates the output in code.

**3. Who checks that the rating falls between 1 and 5?** Structured outputs don't support `minimum` or `maximum`. If the schema is a Pydantic model, the Python SDK strips the unsupported constraints from the schema it sends to the API and validates them client-side; the TypeScript SDK treats Zod schemas the same way. A raw schema in `output_config` travels unchanged, so a job that writes its schema by hand leaves the range out and tests it after the response arrives.